**Disabling the plugin flags and variable for an organization's Claude Code users**

When an administrator does not want members pointing Claude Code at plugins through command-line flags or a variable, three specific names matter: two flags, `--plugin-dir` and `--plugin-url`, and one variable, `CLAUDE_CODE_PLUGIN_DIRS`. Plugins can execute arbitrary code with the user's privileges, so these entry points are among the things an organization can lock down. Switching them off is done with managed settings, which an administrator uses to enforce plugin controls.